# How custom Claude for iOS widgets consume usage

A custom widget is one that Claude makes for you in a chat and that you then place on an iPhone or iPad Home Screen. The feature is in beta on the Pro, Max, and Ultra plans. These widgets draw on your plan's usage limits in several ways.

**What is counted.** Creating a widget counts, and so does changing one. Every answer that a widget gets from Claude counts too. Some content, such as a morning digest, comes from a scheduled task that Claude sets up for the widget, and each run of that task is counted toward the same limits.

**The per-widget ceiling.** A widget can ask Claude 30 times a day on each device. Once it has done so, it can display "Daily limit reached."

**Beyond the plan's limit.** What happens next depends on whether usage credits are turned on.

- With credits on, new widgets, changes, answers, scheduled task runs, and safety checks (Claude's checks of a widget's actions) are paid for from those credits. Spending can happen even while the Claude app is closed. If you turned on auto-reload, it can buy more credits.
- Without credits, a widget that asks Claude displays "Usage limit reached."

**Ending the spending.** There are two routes. You can delete the widget and then look under Scheduled for its task, or you can turn off usage credits in Settings > Usage. The first deals with one widget. After the second, a widget that asks Claude past the plan's limit has no credits to use and shows the usage limit message.